**Creating and editing a Claude Tag Slack channel**

*I'm writing a script to create a Claude Tag Slack channel entry, fetch it later and edit it. I was expecting PUT or PATCH for the edit. What does the Anthropic Python SDK do?*

The edit is a POST. All three operations are on the beta resource `client.beta.organization.claude_tag.slack_channels`:

```python
channels = client.beta.organization.claude_tag.slack_channels
channel = channels.create(**params)
channel = channels.retrieve(id, **params)
channel = channels.update(id, **params)
```

`create` sends POST /v1/organizations/claude_tag/slack_channels. `retrieve` sends GET /v1/organizations/claude_tag/slack_channels/{id}, and `update` sends POST to that {id} path. The identifier argument is named simply `id`, and both `retrieve` and `update` accept keyword parameters after it. Each of the three methods returns a `BetaClaudeTagSlackChannel`.